**Doesn't finding broken rows in an eval get harder as the dataset grows? Our Claude API eval keeps gaining cases, and I figured we'd soon have to settle for spot checks.**

You don't have to settle for spot checks on this class of problem. A short script that loads every case catches duplicates, skew, truncation and broken rows regardless of how large the set is. The script is cheap to run and exhaustive, so none of the cases go unchecked. Sampling belongs to a different job, the close read of twenty to fifty cases, where you judge whether each case is right. For mechanical defects such as a repeated prompt or a cut-off expected answer, run the script over the full set.